In a Claude API agent loop, a whole prompt can end up written to the cache in two cases: at the opening request, and when more than 5 minutes separate a request's start from that of its predecessor. Otherwise the prior request's prompt comes from the cache, and only the remainder is written. This billing pattern, used to cost Anthropic's DRACO benchmark runs on Claude Opus 5.5, is prompt caching with the 5-minute lifetime and a breakpoint placed at the end of every request.